**Showing users what a Claude agent is doing**

An application that wants to print progress notes while an agent works can take them from the `thinking` blocks of Claude API responses. In Python, the loop prints each such block that has text:

```python
for block in response.content:
    match block.type:
        case "thinking" if block.thinking:
            print(f"[update] {block.thinking}")
```

Those blocks count as progress updates when the request, on a supported model such as `claude-opus-5-6`, sets `thinking={"type": "adaptive", "display": "updates"}` and includes the beta header `thinking-display-updates-2026-08-18`.